**Discovery metadata hosted somewhere other than the issuer URL**

Sometimes the address serving `/.well-known/openid-configuration` is different from the `issuer_url` registered for Workload Identity Federation on Claude Platform. By default, `discovery` mode looks for that document under `issuer_url`, then follows its `jwks_uri` to get the signing keys. To point the first of those two fetches elsewhere, set the optional `discovery_base` in the issuer's `jwks` field:

```json
{ "type": "discovery", "discovery_base": "https://..." }
```

Leave `discovery_base` out when both addresses are the same.